The `onboarding` skill of Claude for Manufacturing, a plugin in Anthropic's GitHub repository anthropics/claude-plugins-official, sets the plugin up for one plant on first run. Its output rule tells Claude to print every document the skill produces in the reply, in full. Claude may also save a copy as a Word or Excel file, though never as `.txt`. A file offered in place of the reply is not allowed. The skill's reasoning is that the person reads the reply, where every delimited block and outbound check lives, so a document only on disk "has been neither seen nor checked."